When Claude Managed Agents tool calls run in sandboxes on your own infrastructure, some process has to claim sessions from the self-hosted environment and execute their tool calls. Developers who use the `ant` CLI, the Go SDK, the Python SDK or the TypeScript SDK already have one available. These components are known as prebuilt self-hosted workers.